Base URLs for Claude on AWS come in three patterns, one per offering, each with a `{region}` placeholder:

| Offering | Base URL |
| --- | --- |
| Claude Platform on AWS | `aws-external-anthropic.{region}.api.aws` |
| Amazon Bedrock `bedrock-mantle` | `bedrock-mantle.{region}.api.aws` |
| Amazon Bedrock `bedrock-runtime` | `bedrock-runtime.{region}.amazonaws.com` |

The first two end in `api.aws`. Only `bedrock-runtime` ends in `amazonaws.com`. Anthropic operates the stack behind the first host, and AWS operates the stack behind the other two.